# Scenario: renaming a route on an MCP tunnel

A team wants its `wiki` MCP server to answer as `handbook`. The tunnel runs on Claude Platform, where MCP tunnels are in research preview, and `tunnel.example.com` stands in for its assigned base domain.

**The route key.** `routes` is a flat string map, so the change is one key:

```yaml
tunnel_domain: tunnel.example.com
routes:
  handbook: http://10.20.0.8:8080
```

The short key is valid only because `tunnel_domain` has a value. Without it, the key would have to be spelled `handbook.tunnel.example.com` exactly.

**What the proxy does with it.** For a request to `handbook.tunnel.example.com`, the proxy first seeks a key equal to the whole hostname and finds none. It then strips the `tunnel_domain` suffix and matches `handbook`. Paths and query strings are ignored for matching and reach the upstream MCP server as they arrived, so the rename leaves them untouched.

**The certificate.** The server certificate's Subject Alternative Name must include a DNS name matching `<route>.<tunnel-domain>`, so the work depends on its origin.

- *Generated by the setup component:* nothing to do. That certificate (RSA 4096-bit, 90-day validity, issued alongside an ECDSA P-256 CA valid for 5 years) has a wildcard SAN, and the component's output meets the certificate requirements automatically.
- *Own PKI with `*.tunnel.example.com`:* the wildcard already covers the new name.
- *Own PKI naming only `wiki.tunnel.example.com`:* a new certificate is needed. If its profile adds the optional `ExtendedKeyUsage` extension, that extension must include `serverAuth`.